**The `betas` argument on each Python SDK call**

`betas` is the argument through which a Python SDK call sends `self-hosted-files-2026-12-09` to a self-hosted Claude Managed Agents server, whose Files API is in preview. Supply it on every call that needs the beta, and don't configure the beta once on the client. Session calls add the Managed Agents beta automatically. This example builds a plain client and gives the list to the call:

```python
client = Anthropic()
session_id = os.environ["SESSION_ID"]
betas = ["managed-agents-2026-04-01", "self-hosted-files-2026-12-09"]

files = client.beta.files.list(scope_id=session_id, betas=betas)
```